A site coordinator hears that a volunteer had a bad experience nobody predicted. He wonders whether being a surprise is enough to put it in the special category of problems reported to the ethics board.

Surprise alone is not enough under the example text in section 8.4.1 of the clinical protocol template in the clinical-trial-protocol skill (Anthropic's anthropics/healthcare repository). It says the Office for Human Research Protections (OHRP) considers unanticipated problems involving risks to participants or others to include, in general, any incident, experience or outcome that meets all three criteria. It must be unexpected in nature, severity or frequency. It must be related or possibly related to participation in the research. And it must suggest that the research places participants or others at greater risk of harm than was previously known or recognized. The coordinator checks each criterion against the definition his own protocol adopted.